The `billing_npi` column of the fraud-detection skill's schema is filled from `Claim.provider` when a payer's claims arrive as FHIR resources. In the same `ingest.js` converter, diagnoses come from `Claim.diagnosis[]` and claim lines from `Claim.item[]`. Getting at the data takes either an ndjson export or the FHIR server's base URL together with a bearer token. The anthropics/healthcare repository describes this FHIR route in the skill's LOAD-CLAIMS guide.